To learn a legal team's playbook, Anthropic's legal plugins use a cold-start interview, and to give all skills a common point of reference they use a `CLAUDE.md` file that serves as the practice profile. Every skill reads from that profile. This pairing underlies each of the practice-area plugins in Claude for Legal, whether the work is academic, done at a firm, or done in-house.